**Q: We picked our final binder-gauntlet designs with a consensus rule. A colleague says we can't then report that same rule as independent validation of the set. Is she correct?**

She is. Anthropic's binder-gauntlet skill for de novo miniprotein binders has a conditional caveat for this case in `references/honest-limits.md`. If a consensus rule was used to select designs, Claude is to write this in the dossier, verbatim or close to it: "Because this rule was used for selection, it is part of the objective for the final set and no longer an independent check." The condition matters: the statement applies when the rule chose which designs made the final set. Since yours did, the rule now belongs to the objective, and passing it is not separate evidence.